Before planning a pipeline, a bioinformatics engineer wants to see exactly which instrument parsers her Python environment can already call, and what each is named in code. Anthropic's instrument-data-to-allotrope skill, in the bio-research plugin, uses the allotropy library to convert instrument files to Allotrope Simple Model (ASM) format, and it shows how to check the available vendors directly:

```python
from allotropy.parser_factory import Vendor

# List all supported vendors
for v in Vendor:
    print(f"{v.name}")
```

The loop prints the name of every supported vendor. Common values named by the skill include `AGILENT_TAPESTATION_ANALYSIS` (for TapeStation XML), `BECKMAN_VI_CELL_BLU`, `THERMO_FISHER_NANODROP_EIGHT`, `MOLDEV_SOFTMAX_PRO` and `APPBIO_QUANTSTUDIO`, and the skill notes that there are many more. A value from that list is what she passes when converting a file, as in `allotrope_from_file("instrument_data.csv", Vendor.BECKMAN_VI_CELL_BLU)`.